In Claude Enterprise, a group is a named set of members. Administrators use groups to configure capabilities for many members at once, since setting options one member at a time doesn't scale to organizations with hundreds or tens of thousands of people. Groups normally arrive automatically from the organization's identity provider (IdP) through the SCIM sync. An organization that doesn't sync creates its groups by hand in Organization settings.